Two kinds of patterns in a Zoom Meeting SDK Electron app need explicit security hardening when the app runs in production: raw data patterns and IPC (inter-process communication) patterns. The caution comes from the partner-built Zoom plugin in Anthropic's knowledge-work-plugins GitHub repository, where it is the last of four core notes in `zoom-meeting-sdk-electron`, the skill for embedding Zoom meetings in Electron desktop applications.